Marco volunteers as treasurer for a cycling club and has scripted an action in the email agent demo (`anthropics/claude-agent-sdk-demos`) that tallies costs. He keeps the totals in a module variable, so they don't last from one session to the next.

The email agent's UI State and Components Specification adds a `uiState` object to `ActionContext`, the context passed to action handlers. UI state is structured data stored in the database that survives across sessions. The TypeScript operations are:

```typescript
uiState: {
  get<T>(stateId: string): Promise<T | null>;
  set<T>(stateId: string, data: T): Promise<void>;
};
```

Marco has two details to handle. `get` returns null if the state doesn't exist, so his first run needs a fallback value. `set` sets or updates the entire state, so he passes the full object each time. He reads with `context.uiState.get(stateId)` and saves with `context.uiState.set(stateId, state)`.